**Troubleshooting the Claude API browser use tool**

These entries cover applications that run their own browser and answer calls from `browser_toolset_20260801` without the SDK class.

**The request after a browser turn is rejected.** Count the results. Claude's turn may contain several `tool_use` blocks, and the following `user` message needs a `tool_result` for each of them. One unanswered call is enough for rejection. While inspecting the results, also confirm that the calls ran in order and that every result echoes `"toolset_name": "browser"`.

**The rejection appears only after an action fails.** The loop probably exits at the first error and sends what it has. Stopping execution is right, but the remaining calls still need answers. Give the failed call `is_error: true` plus a description. Give each call after it in the same turn `is_error: true` and the text `Not executed: an earlier action in this turn failed.`, copied exactly.

**Claude never uploads a file or reads the console.** The members `file_upload` and `read_console` are off unless enabled, as are `read_network` and `javascript_exec`. Once the application's executor implements the member and the task requires it, switch it on through `configs`:

```json
{"type": "browser_toolset_20260801", "configs": {"file_upload": {"enabled": true}}}
```

**It is unclear whether the setup supports the tool.** Compare the model against the supported list: Claude Opus 4.8 and later, Sonnet 5 and later, Haiku 5.5, and Fable and Mythos models. The tool can't be used in Managed Agents.